**Q: Calling Claude Managed Agents with curl. Beta header string?**

The value is `managed-agents-2026-04-01`. Claude Managed Agents is in beta, and each request to a Managed Agents endpoint needs a beta header. In raw HTTP, which covers curl, send it like this:

```
anthropic-beta: managed-agents-2026-04-01
```

You can skip this step when you use the SDK or the `ant` CLI, since both set the header for you. One exception applies: if the particular feature you are calling comes with its own header instructions, follow those instead. Beta status doesn't mean a waiting list for the basics, because cloud and self-hosted sandboxes can be used without applying to join.